Ten identical failures in a row fill the log of a dental supply wholesaler's nightly report. Its Python job calls Anthropic's Compliance API over plain HTTP, with an off-the-shelf helper that repeats any 5xx response.

The response in question is a 500 with the header `x-should-retry: false`. The Compliance API sets it when the failure is deterministic, so the request fails identically on every attempt. A generic retry library that retries every 5xx needs an explicit rule:

```python
if response.status_code == 500 and response.headers.get("x-should-retry") == "false":
    retry = False
```

The Anthropic SDK honors this header automatically, so the rule matters for generic HTTP retry libraries like this one. A 500 without `x-should-retry: false` is transient, and the job should still retry it with exponential backoff from 1 second, doubling up to 60 seconds.